# Worked example: tallying artifact exports sent to partners with the Claude Compliance API

Suppose Priya owns a Claude artifact, and her colleague Marco uses "Send to …" on it twice, choosing the same partner both times. A partner is a third-party application listed in Claude's connector directory. Each send exports a file from the artifact and makes it available over a temporary link for the partner to fetch.

**How many activities appear?** `GET /v1/compliance/activities` shows two `claude_artifact_sent_to_partner` activities (`ClaudeArtifactSentToPartner`), one per send. They are recorded in the organization of the artifact's owner, Priya, and Marco is the actor on both.

**What tells them apart?** Both share a `claude_artifact_id`, the artifact the file was exported from. Each has its own `claude_artifact_send_id`, since a new tagged ID is issued for every link created. The field `claude_artifact_version_id` shows which version Marco was served when he sent each one.

**What if the partner fetched only one file?** The count is still two. The activity is recorded whether or not the partner retrieved the file, and the partner's import is not part of it.

This Python function totals sends and exported bytes by MIME type for the `data` array of a response page:

```python
from collections import defaultdict

def tally(data):
    totals = defaultdict(lambda: {"sends": 0, "bytes": 0})
    for a in data:
        if a.get("type") == "claude_artifact_sent_to_partner":
            row = totals[a["mime_type"]]
            row["sends"] += 1
            row["bytes"] += a["size_bytes"]
    return totals
```

An HTML export would be grouped under `text/html`. Grouping by file name is not possible, because the activity records neither the file's name nor its contents.